# Reference card: 400, 404 and 403 from `anthropic-workspace-id`

The `anthropic-workspace-id` header names the workspace for a Claude API request made with a Developer API key. Four failures involve it, and the status code together with the message tells them apart.

| Status and type | Message | Cause |
| --- | --- | --- |
| 400 `invalid_request_error` | Begins "This API key is not scoped to a workspace, so this request must include the anthropic-workspace-id header with the ID of the workspace to use." | The key is scoped to the organization and the header is absent. |
| 400 `invalid_request_error` | "anthropic-workspace-id header must be a valid workspace ID." | The value isn't a valid workspace ID. |
| 404 `not_found_error` | "Workspace `<uuid>` not found." | The workspace is outside the key's reach. |
| 403 `permission_error` | Such as "The account linked to this API key does not have permission for this endpoint." | The key owner's role in that workspace doesn't allow the request. |

**The two 400s share a type**, so read the message. The missing-header error has two remedies: add the header, or use a key that is scoped to a workspace.

**The 404 has several possible causes.** The workspace may not exist, or the key may work only in a different workspace. For an organization-scoped key, the owner may lack access to the workspace. The message shows a UUID, so it won't look like the `wrkspc_` ID that you sent.

**The 403 concerns roles.** Workspace User and Workspace Billing are two roles that can't send Messages requests, so a key whose owner holds either role in the named workspace gets this error on a Messages call.